A small team is building a meeting-notes assistant that posts summaries to each customer's Slack. They keep customer tokens in their own encrypted database table, attach a token to every request, and still can't easily say which customer a given agent run was acting for.

If the agent runs on Claude Managed Agents (beta), vaults and credentials replace that home-made setup. They are authentication primitives: a credential holds the secret for a third-party service, and a vault is the collection of credentials for one end user. The team registers each customer's credentials a single time and afterward references them by ID when creating a session. This removes the secret store they were operating, stops tokens from traveling on every call, and preserves the link between an agent's actions and the end user it acted on behalf of.